**I have a CRM export, a usage spreadsheet, and some notes scattered around. How do I get them to Claude Cowork for a renewal audit, and where does the result end up?**

Drag them into one folder and point Claude Cowork at it as the working folder. Typical inputs are a CRM export of the renewal book, a product-usage CSV, and last quarter's QBR notes. A folder might look like this:

```
Renewals / FY26-Q3
  q3-renewal-book.csv
  usage-90d-by-account.csv
  exec-commitments-open.md
```

Cowork reads from that folder, and it writes the risk audit and the artifact link back to the same place, so inputs and outputs stay together.